A deleted user profile is visible to a webhook handler through the lookup it makes after an event. The platform, which serves the customer with Enterprise Frontier Safeguards (EFS), receives `user_profile.program_status_updated` on Claude Platform, requests the profile whose ID is in `data.user_profile_id`, and gets a 404 error. That result shouldn't be confused with trouble during setup: registering the organization webhook endpoint can fail with either 403 or 404, and those errors are handled with the webhook registration fixes.